**Q: I assume `iq_conversation:write:admin` opens up extra Zoom IQ endpoints that plain `iq_conversation:write` can't call. Correct?**

Not according to the classic OAuth scope reference (`classic-scopes.md`) in the Zoom plugin of anthropics/knowledge-work-plugins. Both scopes list the same set of Zoom IQ APIs, only in a different order. The difference it records is in the descriptions. `iq_conversation:write` is described as "Manage your conversations information", and `iq_conversation:write:admin` as "Manage all conversations information". The shared list runs from List conversations and Get conversation information through Upload IQ file and Delete conversation by conversation ID, with most entries also appearing in a [Deprecated] form.